**Q: Some of the tools on our MCP server are open to anyone and only a few need an account. Can the open ones work in Claude right away?**

Yes, with a setting called "Sign in when needed." It's available when you add a custom connector, which links Claude to a remote MCP (Model Context Protocol) server, and choose "OAuth" as the Sign-in method.

While adding the connector, open the three-dot menu under Other options and turn on "Sign in when needed." Tools that don't need an account then work right away. On Team and Enterprise plans, the person adding the connector, such as an Owner or Primary Owner, turns this on during setup in Organization settings > Connectors.